An agent in a Claude Managed Agents session has options after it launches a multi-agent program: continue with other work, finish its turn, or check how the program is doing. The server executes that program in the background as a workflow run, a beta capability. More than one run can be open in the same session at once. To watch what those runs are doing, a developer reads the session's event stream.